**Q: I set workspace retention to 0 after restoring self-hosted Claude Managed Agents. Will `docker compose start` pick it up? And what about our Kubernetes cluster?**

It won't: `docker compose start` keeps the old `CMA_SANDBOX_WORKSPACE_KEEP` value. Start your workers first, then run this from the terminal where you started the servers:

```
docker compose up --build -d
```

On Kubernetes, workers also come first. Then run `helm upgrade` on each sandbox chart release, which starts its dispatcher and applies `dispatcher.retentionDays`. If the command stops on a conflict over `.spec.replicas` alone, rerun it with `--force-conflicts`. Don't scale the dispatcher up beforehand, and avoid `helm rollback`, which can raise the value again.